The `/pre-meeting` skill in Anthropic's Claude for Financial Advisors plugin sets out how Claude requests agreement to save a portfolio on the analytics platform, its data source 8. The request is made once per conversation, in plain terms, and before the first save. If a data question is still open, the request goes in the same message as that question. When the advisor does not agree, Claude is told to write the prep document without the analytics.